**Getting a 400 in Claude Code that mentions an orphaned tool_result. Is that Anthropic's servers or my network acting up?**

Claude Code classes it as a request error, a category separate from server errors and network errors. It is one of three 400 errors about tool use in that group:

```
API Error: 400 due to tool use concurrency issues
API Error: 400 orphaned tool_result in conversation history
API Error: 400 duplicate tool_use ID in conversation history
```

The second and third name the conversation history as the location of the problem: an orphaned `tool_result` in one case, a repeated `tool_use` ID in the other. For comparison, `API Error: 500 Internal server error` is a server error, and `Socket is closed` is a network error.